**Sessions started hanging after we enabled IP allowlisting. Where should I look?**

Some are paused, others are stuck in the queue. Claude Managed Agents on the first-party Claude API.

**Answer:** Check for addresses missing from the allowlist (a beta feature, as is Managed Agents). Each symptom points to a group:

| Symptom | Addresses to add |
| --- | --- |
| Sessions stay paused while waiting | Servers that send tool results or approvals |
| Sessions stay queued or stop making progress | Self-hosted sandbox workers, and the sandboxes they launch |
| A session keeps running because nobody can interrupt it | People and scripts that stop an agent |

Verify the third group even if you haven't seen that symptom, since those people and scripts cannot interrupt a session from an unlisted address.